**Q: Opened my lite hill-climb report and each case shows just one number per round. Did something break?**

Nothing broke, since that is what `build-report-lite.mjs` produces. The lite builder for `/claude-api hillclimb` writes a summary table plus one row per eval case, and each row carries the primary metric for every round. Links lead to each trace file, so you can open the transcript behind a score. It also writes `trajectory/scores.tsv`, as the full viewer (`build-report.mjs`) does.

For guardrail, performance, `$/run` and `spend` columns, read the markdown status table kept at the top of `narrative.md` in the flow directory. Trend charts, side-by-side transcripts and per-round diffs come from the full viewer, which is used when it is on disk.